Summaries produced by on-demand compaction (Claude API beta `compact-2026-09-04`) are unsuitable for showing to end users, since confidential values can still end up in them. For Claude Opus 5.6 and Claude Sonnet 5.6, the default summarization prompt gives three directions: leave out values that the system prompt or system messages say not to reveal, keep the rule that protects each value, and let content that the user shared appear. A non-blank `instructions` string replaces that default entirely, so write the same three directions into any custom prompt.